The pricing-promotions skill in Anthropic's anthropics/commerce-agents repository sizes a price move from the operator's stated goal: clear a slow line, lift margin, hold volume, or fill particular dates. Claude, as the merchant agent, is told to propose the smallest move that plausibly meets that goal and to state its effect as an expectation drawn from `demand_signal` or the pace figures. Options that are not a cut come first when they fit, namely a shorter window, a narrower scope, or holding the price where it is.